**How much would batching save?**

Say a developer classifies thousands of product reviews with Claude Opus 5.5 through synchronous Messages API calls and wonders whether moving the job to the Message Batches API would lower the bill. Batch API requests are 50% off, which gives a first estimate. To put the batch discount next to the rest of the rates, the developer opens the full price list at https://platform.claude.com/docs/en/about-claude/pricing, the Claude Platform page titled Pricing.